**Q: From the type names, it looks like the Claude beta Messages API gives individual browser tools their own config override objects. Is that so?**

Yes. The beta Messages API on the Claude platform defines per-tool config override objects for browser tools, each named after the tool it applies to. Three of them are:

- `BetaBrowserCloseTabConfig`, the config overrides for `close_tab`, which closes a tab.
- `BetaBrowserDoubleClickConfig`, the config overrides for `double_click`, which performs a double left-click.
- `BetaBrowserFileUploadConfig`, the config overrides for `file_upload`, which sets the value of a file-input element.

These are separate types from the tools' input objects, such as `BetaBrowserCloseTabInput`, `BetaBrowserDoubleClickInput` and `BetaBrowserFileUploadInput`.